Six steps take a clinical trial protocol from basic intervention information to a single combined document. In order they are Initialize, Research, Foundation, Intervention, Operations and Concatenate, and the numbering starts at 0, so Concatenate is step 5. This sequence is the workflow of the Clinical Trial Protocol skill in the Claude for Healthcare plugin, kept in the GitHub repository anthropics/healthcare.